**Expecting a small model to win changes the repeats, not the start**

A team profiles its Claude app and finds it input-heavy, single-shot and flat across effort levels, which suggests a lower tier will be cheapest. The plan should reserve repeat eval runs for the bottom rows of the model × effort grid. The first probe still goes to the top cost-plausible new-generation tier at low effort, exactly as it would for an output-heavy, multi-turn app. Allocating repeats is all that the round-0 diagnostic decides.